**Nit findings and "docs need updating" comments**

A pull request on GitHub can break one of a repository's written rules, or it can change the code so that a written statement is no longer true. Claude reports a newly introduced rule violation as a nit, a minor and non-blocking finding marked 🟡. For a statement that has gone out of date, it points out that the documentation must be updated too. Both behaviors come from Code Review for Claude Code (Team and Enterprise plans) reading the repository's CLAUDE.md files.